**Changing an agent's settings for one Bedrock session**

You may want a single Claude Managed Agents session on Amazon Bedrock (beta) to use a different model, system prompt, tool list, skills list or MCP server list without editing the stored agent. `POST /anthropic/v1/sessions` allows this through the fields `model`, `system`, `tools`, `skills` and `mcp_servers`, placed next to the agent's `id`. The latest agent version is the base unless `version` holds a number. The object that carries these fields is passed as `agent` and has the type `agent_with_overrides`.

```json
"agent": {
  "type": "agent_with_overrides",
  "id": "<agent ID>",
  "model": "us.anthropic.claude-sonnet-5-5"
}
```